**Argument and MCP patterns in Claude Code hook matchers**

Matchers, the strings that decide which tools trigger a Claude Code hook, can go beyond plain tool names. An argument pattern matches specific command arguments for finer control, as in this matcher for Bash commands starting with npm test:

```json
"matcher": "Bash(npm test*)"
```

Tools provided through the Model Context Protocol (MCP) are matched with patterns that follow the format `"mcp__memory__.*"`.